**Briefing: where the Zoom plugin sends readers for OAuth token refresh**

The Zoom plugin is a partner-built Claude plugin in Anthropic's knowledge-work-plugins repository on GitHub. Its README describes it as a plugin for planning, building and debugging Zoom integrations. It helps choose the right Zoom surface, shape implementations, debug failures, and route into the right Zoom references without making the user read the whole documentation tree first.

Among the plugin's skills is one for OAuth, kept under `partner-built/zoom-plugin/skills/oauth/`. That skill includes an example file titled "Token Refresh", at `examples/token-refresh.md`. The file contains no code and no walkthrough of its own. It directs the reader elsewhere with one sentence: "See [../concepts/oauth-flows.md] and official Zoom samples for implementation details."

The first destination, `concepts/oauth-flows.md`, is the OAuth skill's own concept page. The second is a set of four official Zoom sample repositories, all under the `zoom` account on GitHub:

- https://github.com/zoom/oauth-sample-app
- https://github.com/zoom/server-to-server-oauth-token
- https://github.com/zoom/server-to-server-oauth-starter-api
- https://github.com/zoom/user-level-oauth-starter

Two of the four repository names contain "server-to-server", one contains "user-level", and the remaining one is named as a sample app. The example file lists the four addresses without describing what each repository contains or ranking one above another.

A developer who opens the token-refresh example expecting code to copy will therefore need to follow one of these five pointers: the concept page inside the skill, or one of Zoom's four sample repositories.